The `/pre-meeting` skill in Anthropic's Claude for Financial Advisors plugin builds a client review prep document for an advisor. When a prep calls for a new saved portfolio on the portfolio analytics platform (for example BlackRock Advisor Center), the skill tells Claude to re-key today's holdings into it. The first step is to resolve every position through the platform's security search, and the whole set of positions goes out in one batched call rather than one call per ticker. This step belongs to the new-portfolio branch only.